`anthropic.APIResponse` and `anthropic.AsyncAPIResponse` are the names to import and annotate with for `.with_raw_response` results in the `anthropic` Python SDK 1.x. They replace `anthropic._legacy_response.LegacyAPIResponse`, the class that 0.x returned on both kinds of client. `APIResponse` is for values from a sync client, and `AsyncAPIResponse` is for values from an async client such as `AsyncAnthropic`.

```python
# 0.x
from anthropic._legacy_response import LegacyAPIResponse

# 1.x
from anthropic import APIResponse, AsyncAPIResponse
```